**Q: I've got SigV4 signing working for creating environments on Claude Platform on AWS, but where do my session token and my workspace go?**

Both travel as headers. The Claude Platform on AWS example for the beta Create Environment endpoint (`POST /v1/environments`) puts the AWS session token in `x-amz-security-token` and the workspace ID in `anthropic-workspace-id`. They sit beside the three headers that the direct Claude API example also sends, giving this full set of curl header options:

```bash
-H 'Content-Type: application/json' \
-H 'anthropic-version: 2026-10-21' \
-H 'anthropic-beta: managed-agents-2026-04-01' \
-H "x-amz-security-token: $AWS_SESSION_TOKEN" \
-H "anthropic-workspace-id: $ANTHROPIC_AWS_WORKSPACE_ID" \
```

The access key ID and secret are passed separately, through curl's `--user "$AWS_ACCESS_KEY_ID:$AWS_SECRET_ACCESS_KEY"` option together with `--aws-sigv4 "aws:amz:$AWS_REGION:aws-external-anthropic"`. The target URL is `https://aws-external-anthropic.$AWS_REGION.api.aws/v1/environments`.